**How to Assemble the Groundwork for a Client Review**

The client-review skill, part of the meeting-prep-agent plugin in Anthropic's anthropics/financial-services repository, starts with two steps of data work before any agenda is written.

**First, establish the client context.** The skill tells Claude to gather or look up six things:

- the client's name and the members of the household
- the account types, such as taxable, IRA, Roth, 401(k) or trust
- total AUM (assets under management) across the accounts
- the Investment Policy Statement (IPS), which records the target allocation, risk tolerance and constraints
- the life stage: accumulation, pre-retirement, retirement or legacy
- the date of the last meeting and any action items still outstanding

The last item matches one of the skill's notes: "Know your client before the meeting — review notes from last meeting".

**Second, build the performance table.** It has three rows, for portfolio return, benchmark return and alpha. It has five columns: QTD (quarter to date), YTD (year to date), 1-Year, 3-Year and Since Inception. Claude fills it in for each account and again for the household aggregate.

**Third, explain the numbers.** Performance attribution answers which asset classes or positions drove returns, names the top 3 contributors and the top 3 detractors, and checks whether any single position had an outsized impact.

**Fourth, decide how to present them.** The skill's notes say to lead with what the client cares about instead of what the advisor wants to talk about. When performance was bad, the instruction is to address it directly, without hiding or spinning it.